**How does my server find out that someone added my Zoom chatbot, or got rid of it?**

Two webhook events cover this. The Team Chat skill of the partner-built Zoom plugin, found in Anthropic's knowledge-work-plugins GitHub repository, has a webhook events reference for the Zoom Chatbot API that lists them as follows:

- `bot_installed` is sent when the bot is added to an account.
- `app_deauthorized` is sent when the bot is removed or the app is deauthorized.

The two names aren't symmetrical: the install event begins with `bot_`, while the removal event begins with `app_`. Both appear among the five common event types that the reference says a handler will deal with.